Hannah handles budgets for a public health office, and the office's tenant administrator has forwarded her a note saying that their Claude for Government setup is stuck on money. She asks what exactly is wrong and whom to talk to.

The note refers to the check **Fund the billing account** on the Readiness page, which tenant administrators open at **Settings > Readiness** in the tenant admin portal. The check is unfinished when no billing account linked to an active organization has a positive balance. A balance on an account that isn't linked to any active organization doesn't satisfy that condition.

Funding is arranged with Anthropic. Adding credits is a step only Anthropic can do, so the tenant administrator contacts the office's Anthropic representative to move it forward.